The newer tokenizer used by Claude 4.7 and later models, and by Claude Haiku 5.5, turns a given text into roughly 30 percent more tokens than Claude Haiku 4.5 does. The increase is a property of the tokenizer, the component that divides text into tokens, so every model that uses it shows the effect. Claude Haiku 5.5 is one case among them. On each of these models, the exact size of the increase depends on the content being counted.